**Q: What are the rules for the budget number when enabling thinking on a pre-4.6 Claude model in Java? Can I set it equal to `maxTokens`?**

Equal is too high. Claude models older than the 4.6 generation turn thinking on with a fixed token budget through `ThinkingConfigEnabled`, and N in `budgetTokens(N)` has two limits: it must be at least 1024, and it must be strictly less than `maxTokens`.

```java
MessageCreateParams params = MessageCreateParams.builder()
    .model(olderModelId)
    .maxTokens(16000L)
    .thinking(ThinkingConfigEnabled.builder().budgetTokens(8000).build())
    .addUserMessage("Check this proof for gaps.")
    .build();
```

Keep this form to those older models. It is deprecated on Claude Opus 4.6 and Sonnet 4.6, and it returns a 400 on Fable / Mythos 5/5.1/5.2, Opus 4.7+ and Sonnet 5+.